**Writing a pre-flight validator for Claude requests: what should it reject under `2026-10-21`?** I'd like to catch bad payloads before the API does.

Check for three things, each of which returns a 400 error in Claude API version `2026-10-21`:

1. A `document` block placed directly in an `assistant` message. A document nested in another block, such as a web fetch tool result, is allowed.
2. A `text` block with a non-empty `citations` array in a `user` message, including one inside a `search_result` block.
3. Any `temperature`, `top_p` or `top_k` parameter, even at its default value.

Run the validator on more than `POST /v1/messages`. The same rules cover token counting and each request in a Message Batch created with `2026-10-21`.